**Why an unused computer still holds old Claude Code data**

A computer can keep Claude Code session data well past the `cleanupPeriodDays` period if Claude Code is never started on it. The passing of days deletes nothing by itself, because cleanup is triggered by starting the program. The mechanism involved is the retention sweep of Claude Code (local mode), meaning sessions run locally in the terminal or in the Code tab of Claude Desktop.